A parking garage operator keeps a small script that logs in to the company's OAuth authorization server, fetches an access token, and hands it to the agents that adjust rates through an MCP server. The agents run on self-hosted Claude Managed Agents, and the team would like to retire the script.

Workload authorization grants (WAG), which are in beta, take over that job. The Managed Agents server gets an OAuth access token for each agent, in place of a token that the team supplies. It first signs a grant, a short-lived JSON Web Token (JWT) that identifies the agent. It then trades the grant for an access token at the authorization server that protects the MCP server.

This fits only when an authorization server protects the MCP server, and the owners of both servers must set them up to accept grants.